After adding a new hook to settings.json, you may want confirmation that it appears among your configured hooks in Claude Code. Typing `/hooks` in Claude Code gives that confirmation by displaying the hooks you have set up. Nothing can be modified from that view, since it is read-only. If the hook needs a different event, matcher or command, go back and make the change in settings.json itself.